**`SKILL.md` for a plugin's bundled connector**

`skills/file-expense/SKILL.md` is an example path for a Claude plugin skill that uses the plugin's bundled MCP connector. The file opens with `name` and `description` frontmatter, followed by steps that name the connector's tools:

```markdown
---
name: file-expense
description: File an expense report. Use when the user mentions a receipt, reimbursement, or expense, or asks to submit spending for approval.
---

To file an expense:

1. Read the amount, date, merchant, and currency from the receipt.
2. Call the expenses connector's `create_report` tool with those fields.
3. Reply with the report number and its approval status.
```

Claude decides when to load the skill from `description`, so write that line as the situations a user would be in, not as a summary of the file.